**Q: I'm new to the Zoom Video SDK on Windows and building a fairly ordinary video call app. Am I right that the SDK can draw video into my window for me?**

You are right. The Zoom Video SDK Canvas API lets the SDK render video directly to your application's window. The Windows video-rendering example in the Zoom plugin for Claude, from Anthropic's knowledge-work-plugins repository, calls the Canvas API the "recommended approach" for standard video applications.

In that example's C++ code, you get a user's canvas and pass it a window handle (`HWND`), an aspect and a resolution:

```cpp
user->GetVideoCanvas()->subscribeWithView(hwnd, aspect, resolution);
```

Timing matters for remote users. The example makes this subscription in `onUserVideoStatusChanged` once their video is on, and warns against making it in `onUserJoin`.